A finance manager at a design agency is told that several contractors will get access to the company's Anthropic workspace. The agency's agents run on its own Modal account, and he wants to know who is able to cause charges there.

The README for the Modal self-hosted sandbox demo in Anthropic's claude-quickstarts repository gives a direct warning: anyone who can create a session in your workspace with the self-hosted environment's `environment_id` gets a Sandbox on your Modal bill. In its words, "The environment is the unit of trust."

The mechanism is simple. The webhook app drains the environment's work queue and starts a Modal Sandbox per claimed session. A command like the demo's test is enough to trigger one:

```sh
ant beta:sessions create --agent "$agent" --environment-id "$environment" \
  --initial-event '{type: user.message, content: [{type: text, text: "Which tools do you have? Try each one."}]}'
```